**Same settings before and after a tool runs**

Does the request that follows a tool result drop the tools or the system prompt? In Anthropic's Python support chatbot for the Claude API it keeps them. The second request carries the same `model=MODEL`, `system=IDENTITY` and `tools=TOOLS` as the first, the same limit of 2048 tokens, and the whole conversation history, which by then includes the tool request and its result.

```python
follow_up_response = self.generate_message(
    messages=self.session_state.messages,
    max_tokens=2048,
)
```

The settings match because one method wraps `messages.create` for every request: `generate_message`.